A user-defined tool in the Claude API is a tool that the developer describes to Claude. Its definition has three required parts: `name`, `description`, and `input_schema`, which holds a JSON Schema for the tool's inputs. This weather tool shows all three:

```json
{
  "name": "get_weather",
  "description": "Get current weather for a location",
  "input_schema": {
    "type": "object",
    "properties": {
      "location": {
        "type": "string",
        "description": "City and state, e.g., San Francisco, CA"
      },
      "unit": {
        "type": "string",
        "enum": ["celsius", "fahrenheit"],
        "description": "Temperature unit"
      }
    },
    "required": ["location"]
  }
}
```

Here `location` is the only mandatory input, and `unit` is limited to two values.